A team lead maintaining a Model Context Protocol (MCP) client is asked to support questions where users pick several answers. She doubts that the work is worthwhile and wants the reasoning behind it.

SEP-1330, created 2025-08-11, reworked the enum schemas for elicitation (requests for user input) and gave three reasons. The first is standards compliance: patterns such as `oneOf` with `const` and `title` align with the official JSON Schema specification and work with existing JSON Schema validators. The second is flexibility: plain enums and enums with display names are both supported, for single and for multiple choice. The third concerns her effort directly: a client implementation in fast-agent showed that a group of checkboxes adds minimal overhead compared with a single checkbox.

The proposal has Final status and is preserved as history, so her team implements against the current MCP specification.